**Q: Should I teach my coding agent to write a good summary of its progress before each call to Claude's advisor tool?**

There is nowhere to put one, since the call has no parameters. Anthropic's suggested coding timing block for the advisor tool (beta) opens by telling the executor model exactly this:

```text
You have access to an `advisor` tool backed by a stronger reviewer model. It takes NO parameters — when you call advisor(), your entire conversation history is automatically forwarded. They see the task, every tool call you've made, every result you've seen.
```

So the block presents `advisor` as a stronger reviewer, and the context travels automatically. The task, the tool calls the executor has made and the results it has seen all reach the advisor model without the executor restating them.